**Summarized thinking and what it leaves out**

Summarized thinking is what a Claude API request gets from this setting, shown for the Python SDK:

```python
thinking={"type": "adaptive", "display": "summarized"}
```

It gives thinking blocks readable text, which suits a log of the agent's reasoning. The summaries don't show what the thinking cost. That information is in the token counts under the response's `usage` object, where `output_tokens` is the output total and `output_tokens_details.thinking_tokens` is the portion spent on thinking.